**Worked example: trimming a project CLAUDE.md in Claude Code**

Suppose a developer opens a repository's root CLAUDE.md, the file Claude Code loads at session start and keeps in context, and finds three items that look out of place. Each is handled below using the advice in Anthropic's June 18, 2026 article "Steering Claude Code: when to use CLAUDE.md, skills, hooks, and subagents".

**Item 1: a 30-line deployment runbook.** The developer first considers moving it into a rule, a Claude Code file for constraints and conventions. A rule without `paths:` would change nothing, because an unscoped rule works mechanically like CLAUDE.md content: it is loaded all the time and costs tokens all the time. The runbook is a procedure, and the article places procedures in skills. It moves to `.claude/skills/`, where its body enters context only on invocation.

**Item 2: a security review checklist.** This is also procedural, and the article names it alongside the runbook as content for `.claude/skills/`. It becomes a second skill.

**Item 3: the line "always use semantic commit messages".** In this repository the line reflects the developer's own habit, and the team never adopted it. The article advises against putting personal preferences in a project-level CLAUDE.md and says to use local files for them. Every file-based method of instructing Claude Code has a user-level counterpart, which loads in each session whichever repository is open. The developer removes the line from the project file and keeps it with their personal settings.

What remains at project level are the preferences that the whole team shares and that are specific to this codebase.